**Q: Do workflow runs in Claude Managed Agents qualify for zero data retention? And do the transcripts go away when a run finishes?**

Workflow runs in Claude Managed Agents (beta) are not eligible for zero data retention (ZDR). A workflow run is the execution of a program that an agent wrote to run many agents. One exception to the ZDR rule exists: self-hosted Managed Agents under Legacy ZDR.

Transcripts don't disappear when a run ends. A Managed Agents session is a stateful resource, and its transcript persists until you delete it. If you want a transcript gone once the work is finished, deleting it is a step that you take yourself, since the end of a run doesn't do that for you.